**Worked example: creating and inspecting a Zoom Video SDK session**

A developer needs to create a session through the Zoom Video SDK REST API, obtain its SIP dial-in address and check on participants. The paths below come from the endpoint inventory in the partner-built Zoom plugin in anthropics/knowledge-work-plugins. The base URL is `https://api.zoom.us/v2`, and all inventory paths start with `/videosdk/`.

She creates the session, then reads its details:

```
POST https://api.zoom.us/v2/videosdk/sessions
GET  https://api.zoom.us/v2/videosdk/sessions/{sessionId}
```

A GET on `/videosdk/sessions` would list sessions instead of creating one.

Next she needs the SIP URI with passcode. The operation ID is `GetASessionSIPURIWithPasscode`, which suggests a GET, but the listed method is POST:

```
POST https://api.zoom.us/v2/videosdk/sessions/{sessionId}/sip_dialing
```

To see who is in the session and how their connections perform, she uses four GET endpoints. QoS stands for quality of service.

```
GET /videosdk/sessions/{sessionId}/users
GET /videosdk/sessions/{sessionId}/users/qos
GET /videosdk/sessions/{sessionId}/users/{userId}/qos
GET /videosdk/sessions/{sessionId}/users/sharing
```

In order, these list the users, list QoS for the session's users, return QoS for one user, and return sharing/recording details.

Two further calls change the session. `PATCH /videosdk/sessions/{sessionId}/events` applies in-session event controls, and `PUT /videosdk/sessions/{sessionId}/status` updates the session status. When she wants to remove the session, she sends `DELETE /videosdk/sessions/{sessionId}`.